A session in Claude Managed Agents (beta) is not limited to one credential store. If the credentials for the agent's declared MCP (Model Context Protocol) server URLs are held in two vaults, Python code can attach both when it creates the session, because the parameter accepts a list of vault IDs. A single vault is written the same way, as a one-item list. The parameter of `client.beta.sessions.create` that does this is `vault_ids`.

```python
session = client.beta.sessions.create(
    agent=agent.id,
    environment_id=environment.id,
    async_tools={"type": "enabled"},
    vault_ids=[first_vault.id, second_vault.id],
)
```